**Is a custom sampling value an off switch?**

*Settle a debate. She says non-default `top_k` on Claude Opus 4.5 always removes the watermark. I say it's fine. Who wins?*

Neither of you. With `temperature`, `top_p`, or `top_k` at a non-default value, the output "might not" carry Anthropic's text watermark, the marking on text from supported Claude models. Loss is possible, not guaranteed, so she overstates it. You can't count on the watermark being there, so "fine" is wrong as well.

That wording applies to Claude Opus 4.6, Claude Sonnet 4.6, Claude Opus 4.5, Claude Sonnet 4.5, Claude Haiku 4.5, and Claude Opus 3 (model access on request). If you need the watermark on these models, omit all three sampling parameters from your Claude API requests.